**One of our analysts transferred to a sister organization last month. Now our per-member report from the Claude for Government Analytics API has a row with no name and no email. Did we lose track of who that was?**

You can still identify the row by its `user_id`. When you group by member with `group_by[]=actor`, each row's `group.actor` describes the member. Its `deleted` field becomes `true` once the member is deactivated or moved to another organization. After a move, `name` and `email_address` are `null`, and `user_id` stays.

So `deleted: true` doesn't always mean the person was deactivated, because a move sets it too. If your own tool matches rows to people by email address, match on `user_id` instead, since that value remains after the move.